Lena has spent years tuning web caches and domain records. Now she is wrapping an internal catalog in a Model Context Protocol (MCP) server and plans to copy her usual expiry numbers straight across.

Those numbers need converting. MCP proposal SEP-2549 (Final, created 2026-04-09) defines `ttlMs`, the time a client may consider a result fresh, in integer milliseconds. HTTP `Cache-Control: max-age`, DNS TTL and the `maxAge` of GraphQL `@cacheControl` all use integer seconds. The system in the proposal's comparison that shares MCP's unit is gRPC: `grpc-retry-pushback-ms` is a server-provided retry hint in milliseconds, a different use case with a similar pattern.

Lena multiplies each seconds value by 1,000, so a 60-second lifetime becomes `ttlMs: 60000` on her `resources/list` results. Since the SEP is kept as a historical record, she checks the current MCP specification for later changes.